How does an operator keep unrelated pods away from the nodes where self-hosted Claude Managed Agents runs `runc` sandboxes? Under `runc`, the standard container runtime, a kernel flaw can give an agent control of a node and each pod on it, and the nodes must serve sandboxes alone. The reservation uses two markings on each Kubernetes sandbox node. One is a label, `cma.anthropic.com/sandbox-node=true`. The other, which keeps other pods off, is the taint `cma.anthropic.com/sandbox-node=true:NoSchedule`.